A developer maintains a PHP booking site for a chain of hair salons. The client setup passes both an API key and a token "to be safe." After the upgrade to the Claude API's PHP SDK release for API version `2026-10-21`, the site fails as soon as it builds the client.

In this release, `Anthropic\Client` holds one credential, taken from `apiKey`, `authToken`, or `credentials`. Supplying two or more of these arguments throws `\InvalidArgumentException`. Earlier versions accepted the pair and sent each in its own header, the key as `X-Api-Key` and the token as `Authorization`.

```php
// Throws "Pass at most one of `apiKey`, `authToken`, or `credentials`. Received `apiKey`, `authToken`."
$client = new Client(apiKey: $key, authToken: $token);

// Works: a single credential
$client = new Client(apiKey: $key);
```

The message lists the arguments that were received. The developer decides that the site should authenticate with the key and deletes the token argument.